# Glossary: Terms for Claude Refusal Fallback With Fast Mode

**Fallback.** Sending a request that one Claude model refused to another model. It can happen server-side in the Claude API, client-side in the SDK's refusal fallback middleware, or in retry code that you write.

**Entry.** One item in a fallback list, naming a model and optionally a `speed`. Server-side, four states exist. Unset means fast where fast mode is available and has room, and standard otherwise. `"standard"` means standard. `"fast"` means fast only. `null` depends on the beta: `server-side-fallback-2026-07-01` runs it at standard speed, while `server-side-fallback-2026-06-01` reads it as unset.

**Double count.** In server-side fallback, an attempt that is refused at fast speed and goes on to run at standard speed takes two requests from that model's requests-per-minute limit.

**Extra try.** A behavior of the client-side middleware. An entry that omits `speed` retries a fast mode request at `"fast"`. Should that retry return a 429 or 529 error, the middleware sends it one more time with `speed` removed. Entries that spell out `"fast"` get no such try and remain fast only.

**Credit token and `speed`.** In your own retry, removing `speed` yields a standard-speed request and leaves a credit token valid. Adding `speed` to the retry does not keep the token valid.

**`-fast` model ID.** Microsoft Foundry gives fast mode its own model IDs. With client-side fallback or your own retry on Foundry, each fallback should name a deployment of a different model, and leave `-fast` off.